To tell whether a newly created multiagent thread in Claude Managed Agents (beta) is a workflow run's thread, check for a run ID. Threads outside a workflow run show `null` (Go `""`, Java `Optional.empty()`, Python `None`, Ruby `nil`), while a run's thread shows the ID. The field is `workflow_run_id`, spelled `workflowRunId` in Java, `workflowRunID` in PHP and `WorkflowRunID` in C# and Go, and it arrives on the `session.thread_created` event.